A Plugin's folder layout survives an upload either inside one archive or through filenames. Sending a single `.zip` or `.plugin` archive covers every file at once. Sending files individually means one form part each, named by path inside the Plugin, as this cURL option does for `skills/review-pr/SKILL.md`:

```bash
-F 'files[]=@SKILL.md;filename=skills/review-pr/SKILL.md'
```

Both approaches use `multipart/form-data`, matching Plugin creation, and both are accepted by Create Plugin Version in the Claude Plugins API, available only to Claude Enterprise organizations.